**Q: I'm poking around the anthropics/anthropic-sdk-php repo for the first time and found a `fixtures/` folder. What is it for?**

The `fixtures/` directory of the Anthropic SDK for PHP holds shared table-test cases for the streaming accumulator. When a response is streamed, it arrives as a sequence of `message_*` and `content_block_*` events rather than as one finished message. The accumulator is the code that folds those events into the same message that the non-streaming endpoint returns. Each fixture case supplies a captured stream together with the message expected from it, so the tests can check that the folding gives the right result. The directory's README titles them "Shared accumulator snapshot fixtures".